An architect at a smart-home company is choosing where a new voice-assistant backend will call Claude. One column of her comparison sheet asks whether a person at Anthropic opening the content would leave a record that her team can read.

That column corresponds to Access Transparency, which is available to eligible customers. A surface counts as "covered" when human access to content from it generates `anthropic_access` events. Four surfaces qualify:

- the Claude API (`api.anthropic.com`)
- Claude Code using an API key
- Claude Platform on AWS
- Claude Models on Google Cloud (Anthropic managed)

She marks those four "yes" and notes that the events are read through the Compliance API. Two near-matches get "no". The Message Batches API and Files API are not covered despite sharing `api.anthropic.com`, and the Google managed variant of Claude Models on Google Cloud is partner-operated and not covered.